**I keep a `CLAUDE.md` in a subfolder. I assume it gets skipped when Claude looks at a file there through the shell with `cat` or `grep`?**

It isn't skipped. When Claude views a file with one of the single-file Bash viewing commands, Claude Code also loads any subdirectory `CLAUDE.md` and any path-scoped rules that apply to that file. The viewing commands are `cat`, `nl`, `bat`, `batcat`, `head`, `tail`, `sed -n 'X,Yp'`, `grep`, `egrep`, `fgrep`, and `rg`, each run on one file with no pipes or redirects. These are the same commands that let Claude use the Edit tool on a file without a separate Read.